**Reading an agent's skills and tool settings**

Luca has inherited an operations agent from a colleague who left sparse notes. Before he retires an old session on Amazon Bedrock, he wants a record of which skills the agent had and how its tools were set up.

The session object returned by the beta Archive Session endpoint for Managed Agents on Amazon Bedrock lists both under `agent`. Anthropic's example shows this shape:

```json
"skills": [
  { "path": "/opt/company-skills", "type": "sandbox_path" }
],
"tools": [
  {
    "configs": [],
    "default_config": {
      "enabled": true,
      "permission_policy": { "type": "always_ask" }
    },
    "type": "agent_toolset_20260401"
  }
]
```

Here the skill has type `sandbox_path` and points to `/opt/company-skills`. The tools entry has type `agent_toolset_20260401`, and its `default_config` holds `enabled: true` along with a `permission_policy` of type `always_ask`. Luca copies those two arrays from his own response into the handover notes.